# Code review: a Claude Tag setup and teardown tool in Rust

The change under review uses the beta Claude Tag organization resources in the Anthropic Rust SDK. It contains these two calls, and neither method exists:

```rust
// setup
client.beta().organization().claude_tag().slack_workspaces().create(workspace_params).await
```

```rust
// teardown
client.beta().organization().claude_tag().bundles().delete(bundle_params).await
```

**Comment on the setup call.** The `slack_workspaces()` accessor has three methods, and `create` is not among them. It has no `delete` either. The tool can work only with these:

- `list(SlackWorkspaceListParams)` sends `GET /v1/organizations/claude_tag/slack_workspaces` and returns `Page<BetaClaudeTagSlackWorkspace>`.
- `retrieve(SlackWorkspaceRetrieveParams)` sends `GET /v1/organizations/claude_tag/slack_workspaces/{id}` and returns `BetaClaudeTagSlackWorkspace`.
- `update(SlackWorkspaceUpdateParams)` sends `POST` to that `{id}` path and also returns `BetaClaudeTagSlackWorkspace`.

Please rewrite setup so that it lists the existing workspaces:

```rust
// list_params: SlackWorkspaceListParams
client.beta().organization().claude_tag().slack_workspaces().list(list_params).await
```

**Comment on the teardown call.** Bundles can be created, retrieved, updated and listed through `bundles()`, but the SDK gives a bundle no `delete` method, so this step has to be dropped. Because teardown cannot delete a bundle, consider checking for an existing one before each run creates another. `list(BundleListParams)` calls `GET /v1/organizations/claude_tag/bundles` and returns `Page<BetaClaudeTagBundle>`. If the bundle is already there, read it with `retrieve(BundleRetrieveParams)` or change it with `update(BundleUpdateParams)`, which use `GET` and `POST` on `/v1/organizations/claude_tag/bundles/{bundle_id}`. Otherwise call `create(BundleCreateParams)`, a `POST` to `/v1/organizations/claude_tag/bundles`. Those three methods each return `BetaClaudeTagBundle`.